An old team configuration had been copied from project to project for a long time, and Marcus, who maintains it, wanted to find the leftovers. One entry was a hook meant to run a formatter after edits. Its matcher, the part of a hook that names the tools it responds to, listed a single tool: `MultiEdit`. That tool has been removed from Claude Code.

The `/status` command in Claude Code is the place to catch this. Version 2.1.359, dated January 5, 2027, added a `/status` warning for hooks whose matcher names only the removed `MultiEdit` tool. Marcus types `/status` in a session in each project, and the warning tells him that such a hook is present so he can revise or delete it. The condition is narrow: the warning covers matchers in which `MultiEdit` is the only tool named.